`rg -n -F` runs the literal-string searches that build a call-site inventory for upgrading the `anthropic` Python SDK from 0.x to 1.x. Each search looks for one signal, meaning a string that points to code the upgrade may affect.

```
rg -n -F with_raw_response
rg -n -F compaction_control
```

Virtualenvs, `.git`, build output and vendored code are excluded from these searches. The collected hits are kept as a list. That list is the checklist during editing, and the same searches run again at the end to verify the upgrade.